**Q: Do `text_editor_20250124` and `text_editor_20250429` take different fields? I want one helper function that builds either definition.**

One helper will do, because the two text editor tool versions have the same field list in Claude's beta Messages API (`POST /v1/messages`). Each requires `type` and `name`. Each also accepts five optional fields: `allowed_callers` (an array of strings), `cache_control`, `defer_loading` (a boolean), `input_examples` (an array of maps) and `strict` (a boolean).

What your helper must vary is the pair of required values. Version `text_editor_20250124` goes with the name `"str_replace_editor"`, and `text_editor_20250429` goes with `"str_replace_based_edit_tool"`. Here is the first one with an optional field set:

```json
{
  "type": "text_editor_20250124",
  "name": "str_replace_editor",
  "strict": true
}
```